**So my chart screenshot is sitting in the Claude Files API and I've got an ID back. Where in the Python request does that ID actually go?**

It goes inside an `image` content block, in the user message's `content` list next to the text block that holds your prompt. The block's `source` has type `"file"` and carries the ID as `file_id`.

```python
response = client.messages.create(
    model="claude-opus-5-6",
    max_tokens=16000,
    messages=[{
        "role": "user",
        "content": [
            {"type": "text", "text": "What trend does this chart show?"},
            {
                "type": "image",
                "source": {"type": "file", "file_id": image_file.id}
            }
        ]
    }],
)
```

Here `image_file` is the object that `client.files.upload(...)` returned. No beta header is needed with Python SDK 0.124.0 or later. The upload itself is free, while content used in a message is billed as input tokens. A message that references an expired file fails.